**Multiagent session, seen from the application (Claude Managed Agents, beta)**

To the calling application, a multiagent session has the same shape as any other Managed Agents session: it creates one session and reads one stream. The coordinator, the agent that hands work to others, is given delegation tools automatically and chooses for itself when to use them, so the application contains no orchestration code. In this Python example, `agent` is a coordinator with a `multiagent` block and `env` is an existing environment:

```python
session = client.beta.sessions.create(
    agent=agent.id, environment_id=env.id, async_tools={"type": "enabled"},
)
```